Context about which repository and which pull request is under review reaches Claude through the prompt text of the workflow. The expression `${{ github.repository }}` supplies the repository and `${{ github.event.pull_request.number }}` supplies the pull request number:

```yaml
REPO: ${{ github.repository }}
PR NUMBER: ${{ github.event.pull_request.number }}
```

The advice in Claude Code Action's `docs/solutions.md` guide for PR review reads: "Always include `REPO` and `PR NUMBER` for context".